**Q: When a video subscription fails in a Zoom Windows Meeting SDK Custom UI app, does the SDK give a reason? What values should I expect?**

It does, through `onSubscribeUserFail`, a required method of `ICustomizedVideoContainerEvent` that fires when video subscription fails for an element:

```cpp
void onSubscribeUserFail(ZoomSDKVideoSubscribeFailReason fail_reason, IVideoRenderElement* pElement) override;
```

The first parameter carries the reason and the second points to the video render element concerned. The Windows Meeting SDK guide in the partner-built Zoom plugin for Claude (anthropics/knowledge-work-plugins), based on SDK v6.7.2.26830, lists six `ZoomSDKVideoSubscribeFailReason` values:

- `ViewOnly`
- `NotInMeeting`
- `HasSubscribe1080POr720`
- `HasSubscribeTwo720P`
- `HasSubscribeExceededLimit`
- `TooFrequentCall`

The spelling is irregular in one spot: the third value ends in `720`, while the fourth ends in `720P`.